Hook code that still returns `updatedMCPToolOutput` relies on a deprecated field of the TypeScript Agent SDK. Its replacement applies to every tool and is called `updatedToolOutput`. Both are optional and typed `unknown`. They sit beside two optional strings, `additionalContext` and `classifierContext`, in the `hookSpecificOutput` variant whose `hookEventName` is `"PostToolUse"`.

```typescript
{
  hookEventName: "PostToolUse";
  additionalContext?: string;
  classifierContext?: string;
  updatedToolOutput?: unknown;
  /** @deprecated Use `updatedToolOutput`, which works for all tools. */
  updatedMCPToolOutput?: unknown;
}
```